The `bundle_repositories` object that the Claude Tag API returns has two lists: `repositories` for write access and `read_only_repositories` for read-only access. Neither needs an entry for the Bundle to hold GitHub access. A Bundle, which gives Claude access to repositories wherever it is attached in Slack, can hold access that both lists leave out, and access to a personal account's repositories is an example. Seeing both lists empty is therefore no proof that the access is gone. The API is in beta and open to Claude Enterprise organizations only.